The response header `anthropic-thinking-prefix-mismatch` is a convenience with no guarantee behind it. Some Claude Messages API responses include it when they report a dropped thinking block or return a 400 because `prefix_mismatch_behavior` is `"error"`. It offers two hints: `pattern`, the shape of the edit in the vocabulary of the request-diff script `prefix_diff.py`, and `changed_validated`, the first changed path in the request. Anthropic has not published the header, and it may change or stop without notice. Read it when it is there, and never depend on it.